**Decision Guide: Matching a Startup's Constraint to a Reported Agent Deployment**

Anthropic's "Building AI agents for startups" (November 3, 2025) names three things that agents do about the resource limits every startup faces. They reclaim time spent on repetitive work, they provide specialized expertise when it is not available in-house, and they maintain quality while operating at startup speed. A founder can use these to pick the most relevant case to study. All results below are as the article reported them.

**If routine work consumes the team's hours,** study Campfire. This accounting software provider used Claude in its Ember AI chat interface, and accounting teams cut 3 days from the monthly close, spent 90% less time on bank reconciliation and reported 50% faster.

**If the needed specialists are hard to hire,** study eSentire, a managed detection and response provider that protects critical infrastructure in 80+ countries. It uses Claude to reproduce how its elite security operations center (SOC) analysts investigate. Analysis fell from 5 hours to 7 minutes at 95% accuracy, and the threat suppression rate was 99.3%.

**If moving fast puts standards at risk,** study Brex. While automating 75% of transactions, it hit 94% compliance rates against an industry standard of 70% and saved customers $56.5M annually.

**If the delay lies in building the product,** study Lovable, which the article lists under faster product development. Non-engineers and developers built production-ready web applications 20x faster than traditional coding by conversing with Claude. Lovable reached $40M in annual recurring revenue (ARR) in under six months and served over one million active users monthly.